Dmitri is moving a prompt-size checker from api.anthropic.com to Microsoft Foundry. He has changed the hostname, but his code still builds an `Authorization: Bearer $ANTHROPIC_API_KEY` header, and he suspects that line has to change too.

It does. On Microsoft Foundry, a request to Claude's Token Count API, the endpoint that counts a Message's input tokens without creating it, authenticates with a header named `api-key` in place of `Authorization: Bearer`. The header value is the key alone, with no `Bearer` in front:

```bash
-H 'Content-Type: application/json' \
-H 'anthropic-version: 2026-10-21' \
-H "api-key: $ANTHROPIC_FOUNDRY_API_KEY"
```

The other two headers, `Content-Type: application/json` and `anthropic-version: 2026-10-21`, stay as they were. Dmitri sends these with a POST to `https://$ANTHROPIC_FOUNDRY_RESOURCE.services.ai.azure.com/anthropic/v1/messages/count_tokens` and gets the total back in `input_tokens`.